For legal, property and compliance searches in Australia, the Claude marketplace offers a plugin that brings this kind of search into Claude. Setting it up begins with the "Add to Claude" link, found on the plugin's page at claude.com/marketplace/plugins/infotrack. The plugin on that page is named InfoTrack.